Tidy code is a habit for Kenji, so while building an animated background for the Claude Code Desktop app's Code tab, he moves the path of his GPU code file into a constant at the top of `hooks/register.js`. He also wonders whether the path starts from the plugin's root folder. A Claude Code mod (a plugin whose hooks draw in the interface) names its shader file through the `module` prop of the `Shader` element, and that prop has two rules. It must be a string literal, so a variable doesn't qualify. Its path is relative to the file that draws the element. With `glow.ts` next to `register.js` in `hooks/`, Kenji writes the path inline in his JavaScript:

```javascript
return Shader({
  module: './glow.ts',
  children: [Svg({ source: STILL, alt: 'A dark blue background' })],
})
```

`STILL` is his SVG markup. `Shader` requires Claude Code v2.1.326 or later in the Code tab.